**Acceptance test plan: cutover from `anthropic` to an in-house model gateway**

*Scope.* A self-hosted Claude Managed Agents server changes `inference.provider` from `anthropic` (the Claude API) to `gateway`, meaning your own model gateway. In this plan the gateway's `format` setting is something other than `anthropic-messages`.

*Preconditions.*

- `inference.model_fallback` has been removed from the settings, because only `anthropic` accepts it.
- The gateway is confirmed to run in each region that agents pin with `inference_geo`. After cutover those agents keep running and still display their region, but the server ignores it without warning, so the displayed value is not evidence.

*Tests.*

| Test | Expected result |
| --- | --- |
| Run an agent that lists `web_search` and `web_fetch`, with web tools turned on | The agent runs without either tool, no error appears, and the definition still lists them |
| Give that agent web access through a custom tool or an MCP server | The tool is available, as with every provider |
| Save a new agent with `speed` set to `"fast"`, with `fast_supported` unset | The save fails with `fast speed not supported for model` |
| Run an agent saved earlier with `speed` set to `"fast"` | It runs at standard speed with no error |

*Client check.* Session creation code must leave out `async_tools` (`asyncTools` in Java and PHP, `AsyncTools` in C# and Go). That rule applies to a gateway in any format.

*If results are unacceptable.* Setting `fast_supported` to `true` in a model's entry enables fast mode when the provider serves that model in fast mode. A gateway in the `anthropic-messages` format supports both web tools, and the server then accepts fast mode by default for Claude Fable 5.2, Claude Opus 5.5 and Claude Opus 5.